**Q: I'm new to Pi Security. If I add its plugin to Claude, which tools should I look for to work with design reviews?**

Four of the plugin's tools are for design reviews. These are their exact names:

```
pi_design_review_get
pi_design_review_markdown_create
pi_design_review_url_create
pi_design_reviews_list
```

Two of them end in `_create`, one with `markdown` in its name and the other with `url`. The remaining pair end in `_get` and `_list`. Watch the spelling when you refer to them: the list tool uses the plural `reviews` (`pi_design_reviews_list`), while the other three use the singular `review`.